**Before you clone the database for testing**

Copying the database of a self-hosted Claude Managed Agents deployment and starting another server on it, for staging as an example, creates a server that can delete the original deployment's files. You prevent that by limiting who can reach the storage. Grant access only to the deployment that owns the file store, which is the bucket or directory that the Files API (preview) uses for file contents.